**Q: Our primary endpoint is mean change from baseline in systolic blood pressure. What command does the clinical-trial-protocol skill use to size the trial?**

A mean change is a continuous endpoint, so for a superiority design Anthropic's clinical-trial-protocol skill (life-sciences repository) runs the calculator with `--type continuous`:

```bash
python scripts/sample_size_calculator.py \
  --type continuous \
  --effect-size [user provided value] \
  --std-dev [user provided value] \
  --alpha [user provided or 0.05] \
  --power [user provided or 0.80] \
  --dropout [user provided or 0.15] \
  --design superiority \
  --output waypoints/02_sample_size_calculation.json
```

You provide the two values specific to this endpoint type: `--effect-size`, the expected mean difference between groups, and `--std-dev`, the expected standard deviation. The design flag is `superiority`, and the results are written to `waypoints/02_sample_size_calculation.json`.